**Two kinds of slash entries that come with Claude Code**

Most built-in commands in Claude Code run fixed logic directly. Another group hands Claude a detailed prompt and leaves it to carry out the work with its tools. Members of this prompt-based group are called bundled skills, and examples include `/debug`, `/code-review`, `/loop`, `/batch`, `/claude-api` and `/doctor`. Typing `/` plus the name starts one. For some of them, Claude may also start the skill by itself when it is relevant.